A company sometimes answers a demand it has received with a demand of its own, a counter-demand. Anthropic's Litigation Counsel Plugin (litigation-legal, in the GitHub repository anthropics/claude-for-legal) stores that outbound demand in `demand-letters/` and cross-links it back to the folder under `inbound/` that holds the incoming demand. To start the counter-demand, the triage of the received letter hands off, pre-populated, to `/demand-intake`.